Season recaps for an amateur soccer league are written by Claude, and the job runner wraps every call in a retry. The volunteer who maintains it records cost from only the last successful attempt at each step, on the theory that a repeated attempt is just the same step again. His totals come in below the bill.

The recaps use Resumable Messages, a beta feature in which one turn can pause and be continued over several requests. For such a turn, the API bills each request that it serves, and retries are included. A step that the API served twice is two billed requests.

To make the numbers match, the runner should log every served request in the turn, first attempts and retries alike. If it resumes every pause, summing `usage` across those requests also gives it a total to compare with its own limit for the turn.